A user deciding whether to connect Claude to IDC's research library may want to know what the connection can change and what it can reach. Nothing in the user's account gets created, edited or deleted, and the only content fetched is IDC content covered by the user's entitlement. Those are the limits that the Claude marketplace listing sets out for the IDC Quanta connector.